**Goal conditions, spec files, and checks for unattended Claude Code runs**

A goal condition, a spec file, or a failing test that has to turn green each tell an unattended Claude Code run what done looks like. The test suite, a `Stop` hook, or some kind of review step lets the run check its own work. Put both kinds in place before you walk away. While you're watching, you catch missing context within a message or two; with nobody there, Claude can spend the entire run building on a wrong assumption.